Rafael has a working similarity search over his warehouse tools, and he has told Claude that a search tool exists. The piece in the middle is missing: the Python function that runs when the search is requested.

The Claude Cookbook recipe "Tool search with embeddings" (November 24, 2025) supplies it as `handle_tool_search(query, top_k=5)`. It passes the query to `search_tools`, the embedding-based function that returns ranked results, each holding a `"tool"` definition and a `"similarity_score"`. It then turns every result into a `tool_reference` content block, which names a tool without repeating its full definition. Leaving out the recipe's print statements, the logic is:

```python
def handle_tool_search(query: str, top_k: int = 5) -> list[dict[str, Any]]:
    results = search_tools(query, top_k=top_k)
    return [
        {"type": "tool_reference", "tool_name": result["tool"]["name"]} for result in results
    ]
```

Rafael can test it directly with a call like `handle_tool_search("stock market data", top_k=3)`.